You can bring up the simulator view in Claude Code Desktop on macOS yourself rather than waiting for Claude to open it. One of two conditions has to hold first: either a simulator is attached to the session, or Claude Code has detected iOS app work. After that, go to the side panel or the session's title bar and select **iOS Simulator**, which opens the public beta iOS Simulator pane.